**Q: We embed Claude Code in our own app and write our own instructions for browser use. Can we keep the Chrome tools but drop the built-in browser guidance?**

Yes. Set the environment variable `CLAUDE_CODE_DISABLE_CFC_PROMPT` to `1`. The Claude in Chrome browser tools stay available, while Claude Code omits the Chrome section of the system prompt and the `/claude-in-chrome` bundled skill. The variable is meant for hosts like yours, which embed Claude Code and supply their own browser guidance. It requires Claude Code v2.1.257 or later.

```bash
export CLAUDE_CODE_DISABLE_CFC_PROMPT=1
claude
```

In VS Code there is one extra effect: with the variable set, the extension at v2.1.314 or later also leaves the Claude in Chrome instructions out of a session's messages.